Finishing the bucket setup doesn't let your team start on Safety Cases. In the Enterprise Frontier Safeguards (EFS) beta, the setup file from the Claude Console leaves out the access needed to review or respond, and you supply that through Google Cloud IAM. The files in question are in your Cloud Storage bucket at paths like `<organization ID>/review-responses/<case_id>.json` or `<organization ID>/review-cases/<id>.json`, all beneath the folder that carries your Anthropic organization ID as its name.